After Ravi, a platform admin, pasted a long client ID into his company's cloud sign-in setup, some developers could work while others had every prompt refused with `one of these is missing, too long, or can't be used`.

Claude Code shows this message when settings for in-app sign-in, its own sign-in to the organization's cloud provider, have a problem. After the colon, the message names the settings to check. Ravi corrects the matching fields on the **Connection** page of the Enterprise Admin Console, and Claude Code refuses each prompt until he does.

Length limits differ by version. Claude Code accepts a client ID of up to 512 characters and scopes of up to 512 characters each. Versions before 2.1.345 accept a client ID of up to 128 characters and scopes of up to 512 characters in total.